Fetching a JWT-SVID (a workload's SPIFFE identity as a signed token) requires the caller to name an audience, and for the Claude API there is no choice to make. The value is fixed at `https://api.anthropic.com`. A workload using spiffe-helper sets it as `jwt_audience`, while one calling the SPIFFE Workload API passes it to `FetchJWTSVID`. On Anthropic's side, the Workload Identity Federation rule repeats it in the `audience` matcher.